# Launch planning: which calls trigger a new grant?

With workload authorization grants (WAG, beta) in Claude Managed Agents, Anthropic obtains access tokens for an MCP server by signing a grant and exchanging it at the server's authorization server. Signing is limited per organization per minute, so a launch plan should separate traffic that needs a new token from traffic that doesn't.

Anthropic requests a token in three situations:

- the first time a call needs one,
- when the current token nears expiry,
- when the server returns a 401.

Tokens are held per agent and per credential. Every session of one agent that uses a given `wag` credential shares the token, and an inline agent or an outcome evaluation uses the token of the session's agent.

Compare two launches against a single credential.

**Many sessions, one agent.** A ticket-triage agent opens hundreds of sessions. They share one access token, and adding inline agents or outcome evaluations introduces no separate tokens.

**Many agents, one session each.** Each distinct agent needs its own token even though all of them use the same vault. If each agent calls a second server through a second credential, it needs a second token as well. Starting them all together concentrates the token requests in a short window.

The second shape is the one that presses on the limit. If your organization exceeds it, calls that need a new token fail until the next minute. Spreading the first calls of new agents over several minutes lowers the number of grants signed in each one.